In October 2024, a small insurance office's developer needed to move data through an old desktop program that had no programmatic interface. His scripts clicked at fixed screen positions and broke whenever a window moved.

Claude API gained a fitting feature on October 22, 2024: computer use tools. These tools are Anthropic-defined, meaning that Anthropic specifies them and the developer does not design them. They were added for use with the upgraded Claude Sonnet 3.5, which became available on the Claude API the same day, so at launch the approach was to pair the tools with that model. An updated version, `computer_20250124`, followed on February 24, 2025 with commands such as `scroll` and `triple_click`, and it requires the `computer-use-2025-01-24` beta header.